**`RateLimitError`, `NotFoundError` and the other status classes: what they are for**

`RateLimitError` and `NotFoundError` are examples of the typed exception classes that the Anthropic SDKs raise when a Claude API request fails. Each HTTP status code maps to a specific class in each SDK. In the Python SDK, `RateLimitError` stands for a 429 and `NotFoundError` stands for a 404. Code should always branch on these classes. It should not search the error message for particular strings.

```python
try:
    msg = client.messages.create(...)
except anthropic.RateLimitError as e:   # selected by class, not by message text
    ...
```